Schema enforcement for Claude's tool inputs is chosen tool by tool. Each definition in a Claude API request's `tools` list that should be enforced carries its own top-level property, written beside that tool's `name`, `description` and `input_schema`. The property is `strict`, its value is `true`, and the feature that it enables is strict tool use. As JSON, such a definition reads:

```json
{
  "name": "get_weather",
  "description": "Get the current weather in a given location",
  "input_schema": {
    "type": "object",
    "properties": {
      "unit": {"type": "string", "enum": ["celsius", "fahrenheit"]}
    },
    "additionalProperties": false
  },
  "strict": true
}
```